`quickdesign cost` and `quickdesign video models` are the two QuickDesign CLI commands that the QuickDesign skill (quickdesign plugin, anthropics/claude-plugins-community) gives for checking live facts about Seedance 2.0 Reference-to-Video. The first computes the exact cost, shown here with `-d 12 -r 1080p`. The second, filtered through `jq` on the slug `seedance-2.0-r2v`, prints the model's registry entry.

```bash
quickdesign cost seedance-2.0-r2v -d 12 -r 1080p   # exact compute
quickdesign video models | jq '.data[] | select(.slug=="seedance-2.0-r2v")'
```